**`gateway.yaml.example` in the Claude apps gateway AWS example**

`gateway.yaml.example` is the gateway config template in the `examples/gateway/aws` directory of the anthropics/claude-code repository. The directory's README calls it "AWS-shaped": it is set up with Amazon Bedrock as the upstream and Okta as the IdP (identity provider). The template is part of the reference artifacts for running Claude apps gateway on AWS, which are a working example rather than a supported production deployment.